For some older Claude models, a token budget is the only route to thinking. A Messages API request must set `thinking` with `type: "enabled"` and a `budget_tokens` value, which is manual extended thinking; with no `thinking` parameter, the model does not think. This describes Claude Haiku 4.5 (`claude-haiku-4-5-20251001`). It also describes Claude Sonnet 4.5, which is retired everywhere but Amazon Bedrock (`bedrock-runtime`), and Claude Opus 4.5 (`claude-opus-4-5-20251101`), which carries a deprecation on Anthropic-operated platforms.